**Looking up Files.com logs, automations and remote servers from Claude**

Listing the action log or the API request log of a Files.com site corresponds to the tool names `List_Action_Log` and `List_Api_Request_Log`. Finding a remote server corresponds to `Find_Remote_Server`, while automations have both a list tool, `List_Automation`, and a find tool, `Find_Automation`. These five names appear among the tools on the Claude marketplace listing of the Files.com MCP connector.